**Limiting External Storage to one user profile**

To make a bucket attachable only to Workspaces with a particular user profile, an organization binds it to that profile when registering it as External Storage in the Claude API. The decision is permanent, as the binding can't be edited afterward, and the identical ID has to appear in the bucket's setup. The binding is optional and is made by sending `user_profile_id`, with a value such as `uprof_01SDCCSbTxrXDpWc1phhtcfK`, to the beta endpoint `POST /v1/organizations/external_storage` (`anthropic-beta: efs-2026-10-01`).